To make a Claude API agent finish sooner, a developer can tell it that time counts and let it see how much has gone by. Telling it takes this wording: "Time matters here: do not spend time that can be avoided, and the earlier a correct result is obtained, the better." Letting it see takes an elapsed-time clock in the messages. Anthropic tested both additions together on Claude Opus 5.5 and calls the technique "show the model elapsed time".